While drawing an architecture diagram for a bike-share dispatch tool, a developer labels each outgoing call with its data handling status. He has marked the call that starts sessions, but he is unsure whether the agent and environment calls need the same label.

They do. The data handling status of Claude Managed Agents (beta) applies to three endpoints:

- `/v1/agents`
- `/v1/sessions`
- `/v1/environments`

One label serves all three. Managed Agents is not eligible for HIPAA, a status that holds for all of its sub-features. It is not eligible for zero data retention (ZDR) either, except for self-hosted Managed Agents under Legacy ZDR. He can add one more note beside the sessions arrow: sessions are stateful resources, and their transcripts persist until you delete them.